**Ten at a time, and one failure stays local**

At most ten subagents work simultaneously in Anthropic's Python orchestration mode example for the Claude API, however many subtasks were queued. The PHP port ignores that cap and goes through them one after another. Every prompt is first checked against the journal of saved results, and a subagent that breaks contributes an error string while the others carry on. The number in flight is set by `MAX_CONCURRENT = 10`, and the number of prompts accepted from one `Workflow` call is set by `MAX_TOTAL_SUBTASKS`.